**Tight on space in a mobile menu.** "Claude Agent" wraps onto a second line in our picker. We integrate Claude Managed Agents. May I cut it to one word?

That depends on how the menu is labeled. The branding guidelines for Claude Managed Agents (a beta feature) permit the bare label "Claude" when it sits within a menu already labeled "Agents". If your picker carries that label, the shorter entry is fine. A picker titled something else, say "Tools", doesn't meet the condition. In that case, either relabel the menu "Agents" or keep "Claude Agent", which is allowed and is the preferred wording for dropdown menus.